**Data and privacy / Inference hooks: the settings page location**

**Data and privacy / Inference hooks** is the breadcrumb of the page where a Claude Enterprise organization configures Inference hooks, the feature that sends prompts and tool calls to its AI security server for a verdict. The breadcrumb reflects the route in claude.ai: open **Organization settings**, go to **Data and privacy**, then open the **Inference hooks** section. The page becomes available once **Allow for your organization** is turned on in that section.